**Do I need to export my EKS cluster's signing keys and upload them so that Anthropic can trust my pods' tokens?**

There is nothing to upload. EKS OIDC issuers publish a public JWKS endpoint (a JSON Web Key Set), so a Workload Identity Federation issuer for the Claude API should use discovery mode:

```json
{
  "name": "staging-eks-uswest2",
  "issuer_url": "https://oidc.eks.us-west-2.amazonaws.com/id/...",
  "jwks": { "type": "discovery" }
}
```

Two conditions apply. The `issuer_url` has to be an exact match for the `iss` claim in the projected service-account token, so fill in your cluster's full URL. Every EKS cluster also has its own OIDC issuer, which means you register a separate federation issuer for each cluster whose pods call the Claude API.